**Q: I know a 503 normally means "try later," but one flagged message has returned 503 from the Safety Cases API every time I've read it. How long do I keep retrying?**

A repeated 503 on a message read calls for more than another retry. If the workspace has a customer-managed key (CMEK), check that key. On Claude Platform on AWS, consider when the message was sent, because one that predates the workspace's use of its safety data bucket can go on returning 503.

When the message still can't be read, investigate it by another route. Look for its Transcript if the workspace has a Case bucket, and otherwise rely on your own logs.